**Which computer use versions does Claude Opus 5.6 accept? I'd like to keep `computer_20250124` for now.**

You can't keep it. The only way to use computer use with Claude Opus 5.6 is the `computer_toolset_20260801` toolset. Every earlier version gets a 400 error, and that includes both `computer_20250124` and `computer_20251124`.

On the Claude API, the failure is easy to spot in logs. The message names the rejected type and begins with this text:

```text
'claude-opus-5-6' does not support tool types:
```

Plan the move to the toolset as part of the model switch. It involves a new entry in `tools`, removal of the earlier version's beta header, and updates to your agent loop.